# Team style guide: declaring tool classes for Claude (Anthropic Java SDK)

These rules apply to Java code that uses tool use, the Claude API feature through which the model can answer with an instruction to call an external tool or function, parameters included, when that suits the request better than plain text.

**Rule 1: Treat the schema as the model's guide.** Each tool is defined by a JSON schema. The model consults the schemas to determine when to use a tool and how, so review them as carefully as any interface.

**Rule 2: Pick the class name with the tool name in mind.** The Anthropic Java SDK can derive a tool automatically from an arbitrary Java class, and the tool's name is the class name in snake case. `ConvertCurrency` yields `convert_currency`. Renaming the class therefore renames the tool.

**Rule 3: Review fields as parameters.** The fields of the class define the tool's parameters.

**Rule 4: Declare tool classes top-level or `static` nested.**

```java
class Assistant {
    // Rejected: non-static inner class
    class ConvertCurrency {
        public String targetCurrency;
    }
}
```

```java
class Assistant {
    // Accepted: static nested class
    static class ConvertCurrency {
        public String targetCurrency;
    }
}
```

The reason is deserialization. The SDK relies on the Jackson Databind library, `com.fasterxml.jackson.databind`, to convert tool inputs into instances of the class, and Jackson Databind cannot instantiate inner classes that lack `static`.

**Rule 5: Use "strict" mode when the JSON must match.** Tool use supports a "strict" mode in which the model's JSON output follows the JSON schema that the request provides in its input parameters. Any tool whose code depends on that exact shape should be set up with it.